**Scheduled deployments: status, access and ways to stop them**

Scheduled deployments belong to Claude Managed Agents and are in beta on Claude Models on Google Cloud (Anthropic managed), where Anthropic runs the Claude API and Google Cloud handles access and billing. The creator's access is checked when the deployment is created. Individual scheduled runs don't trigger a fresh check, so they go on firing even once that creator's Google Cloud access has been revoked. Three actions stop a deployment:

* Pause it.
* Update it.
* Archive it.